**Cited answers across cloud providers**

Moving a workload between clouds raises the question of which Claude features come along. Answers that point to exact passages in supplied documents can be requested directly on the Claude API and on Microsoft Foundry. AWS has three options: Amazon Bedrock, Amazon Bedrock (bedrock-runtime) and Claude Platform on AWS. Google has two, the Anthropic-managed and Google-managed versions of Claude Models on Google Cloud. That makes seven platforms whose Messages API supports the feature, which is named citations, for all models.